The identifier `rlt_01NwFawrTvAijwqn8AjKVBPS` turns up in both of Anthropic's example listings for the Claude Rate Limits API, under different field names. On the organization entry (`"type": "rate_limit"`) it is `id`. On the workspace entry (`"type": "workspace_rate_limit"`), which has no `id` field and adds `workspace_id`, it is `rate_limit_id`. In these examples both entries show the same `group` object, labeled "Claude Opus 5.5", and the same `models` list, `["claude-opus-5-5", "claude-opus-5-6"]`.